Firewall rules for a Claude Enterprise MCP tunnel take one of four shapes, depending on how your network filters traffic. With hostname filtering, allow the hostnames your deployment uses. With wildcard filtering, `*.relay.anthropic.com` can stand in for the two tunnel client hostnames. With IP address filtering, allow outbound TCP 443 to the ranges that Anthropic's IP addresses page lists as inbound, which covers the connections to Anthropic. The fourth shape sends the stack's connections to Anthropic through a forward proxy.